**A denied folder that shell commands can still read**

An administrator at a robotics startup blocked a shared folder centrally. During a review she sees that Claude refuses to open a file there directly, while a shell command in the same session printed its contents.

The developer's own Claude Code settings can explain the difference. If a developer sets `sandbox.filesystem.allowRead` there, commands that run in Claude Code's sandbox can read the listed paths. This works even when the organization denies them with `sandbox.filesystem.denyRead`, with `Read` deny rules, or with **Block reads outside working directories** in the Enterprise Admin Console.

Claude's file tools aren't affected: they still follow `Read` deny rules and **Block reads outside working directories**. For `sandbox.filesystem.denyRead` and `Read` deny rules, `sandbox.filesystem.allowManagedReadPathsOnly` set to `true` in the computer's managed settings stops the override. She shouldn't set it alongside **Block reads outside working directories**, which then doesn't reach sandboxed commands.